**Fetching resource IDs from PHP, Java, Rust or the command line**

Before rotating a mounted repository's GitHub token in Claude Managed Agents (beta), you need that resource's ID, and listing the session's resources supplies it. The syntax depends on where you work: arrows in PHP, chained method calls in Java and Rust, and a colon-separated command in the CLI.

- PHP: `$client->beta->sessions->resources->list()`
- Java, Rust: `client.beta().sessions().resources().list()`
- CLI: `ant beta:sessions:resources list`